Lucía, a museum registrar, keeps catalogue descriptions in a folder that belongs to her exhibition project. In a Chat conversation inside that project she asks Claude to fix the typos and save over the originals. The files in the folder stay as they were.

Nothing has failed. In Claude Desktop on third-party (3P), project folders are read-only in Chat conversations. Claude can't overwrite the catalogue files from there, so her originals can't be changed from Chat.

Files that Claude creates during a Chat conversation go to `outputs/`, the scratch space in that conversation's working directory on the device. Lucía can ask Claude for the corrected wording, review it, and put the changes into the project folder herself.